The Salesforce Development plugin in the Claude marketplace includes three components that its listing marks with the note "Runs on your computer." Their names are Salesforce API Context, Salesforce LSP, and Salesforce Metadata Experts. They appear under "What's included," next to the plugin's skills, slash commands, agent and hooks for building Salesforce apps and agents.